A marketing engineer would like his morning Slack summary to pull in a few industry headlines, and he notices that the agent's web tools are switched off. He assumes that turning them on is harmless because the sandbox already limits which hosts can be reached. The Daily brief quickstart in anthropics/claude-quickstarts says otherwise: keep `web_search` and `web_fetch` disabled in `agent.md`.

The reason is where these tools run. In this Claude Managed Agents project, `environment.yaml` defines the agent's sandbox and its allowlist. The two web tools run outside the sandbox, so that allowlist does not apply to them. With both disabled, the agent reads what it was designed to read: Slack, through `curl` and a token limited to slack.com, and GitHub, through the MCP server with a read-only token.